**Q: As a Claude for Government tenant admin, do the keys I make eat into each organization's key allowance? How many can I have?**

They're counted separately. API keys created in the Claude for Government tenant admin portal have their own limit of 50 active keys, apart from the limit that each organization has. The 50 applies whatever the keys read, so a key for the Compliance API's activity feed counts against the same tenant total as a key that reads something else. These keys never expire, so revoke the ones you no longer use, which you do on the page in the tenant admin portal where they were created.